Jonas builds a sales-figures assistant whose users type large numbers with thousands separators inside full sentences. He wants to see what an arithmetic function actually receives when such a question goes through Claude.

The sample output of the Claude Cookbook calculator recipe (April 3, 2024) records one case. The recipe offers Claude a custom `calculator` tool through the Claude API's Python SDK, and its code names the model `claude-opus-4-1`. The question was "What is the result of 1,984,135 * 9,343,116?" Claude requested the tool with a bare expression and no commas:

```python
{'expression': '1984135 * 9343116'}
```

The application's function returned `18538003464660`. Claude's final reply was "Therefore, the result of 1,984,135 * 9,343,116 is 18,538,003,464,660." In that recorded run, the separators were dropped for the tool input and restored in the answer.